A logistics software vendor reaches Claude through a cloud platform. It wants Anthropic to be able to tell its freight customers' traffic apart, and an engineer is about to copy a setup script from a friend whose startup calls the Claude API directly.

The right feature is user profiles, which give each end customer an ID so that a safety restriction or ban can apply to that customer alone. The copied script may not fit, however. For anyone using Claude through a cloud platform, that platform decides two things: which organization holds the user profiles, and how their IDs are sent on requests.

The engineer should find out both answers for the vendor's cloud platform before creating the first user profile, and only then write the code that registers freight customers and attaches their IDs.